**Isolated prompting**

Isolated prompting is a technique from the Claude Cookbook guide "Prompting for frontend aesthetics" (October 21, 2025). It means prompting Claude on one design dimension, such as typography, color or motion, or locking in one particular theme. It replaces the guide's full aesthetics prompt, which covers four design areas at once. The guide, whose notebook calls `claude-sonnet-5-5`, credits isolated prompting with faster generation times and more predictable outputs.